**When Claude Code v2.1.248 is needed for `/loop`**

Version v2.1.248 or later of Claude Code is required for two scheduling behaviors if you run on Microsoft Foundry, Google Cloud's Agent Platform, Claude Platform on AWS, or Amazon Bedrock, or if you have switched off feature-flag fetching. No provider is excluded from them, and disabling the fetching doesn't rule them out either. The two behaviors both belong to `/loop`: letting Claude choose the interval dynamically, and running the built-in maintenance prompt when you supply no prompt of your own.